**Q: Does the corporate-legal M&A setup ask anything about closings or keeping the deal team informed?**

The last part of the M&A module is devoted to both. In the cold-start interview for the corporate-legal plugin (Anthropic's claude-for-legal repository), the closing checklist and deal team briefing questions ask where your closing checklist lives, whether in Excel, Smartsheet or a deal management tool, and who owns updates to it.

They then turn to briefings. You are asked how often you brief the deal team (daily, weekly or milestone-based) and by what channel (email, Slack or call). A final question asks what the business side actually reads versus what is for the file. The answers go into `## M&A` in the plugin config.